**Does `created_by` on an organization invite hold a plain user ID string? My code treats it that way and breaks.**

It holds an object, and the user ID is one level down. In the example response of Get Invite, the Claude API's beta organization endpoint `GET /v1/organizations/invites/{invite_id}`, the field looks like this:

```json
{
  "created_by": {
    "type": "user_actor",
    "user_id": "user_01WxYzAbCdEfGhJkMnPqRsTu"
  }
}
```

The object has a `type` of `"user_actor"` and a `user_id` that begins with the prefix `user_`. Change your code to read `user_id` inside `created_by`. That value is distinct from the invite's own top-level `id`, which in the example begins with `invite_`.